Ten minutes before a release meeting, a developer on a language-tutoring app finishes testing a new Claude prompt for correcting learners' essays. The summary line shows a higher average score, and she is ready to paste it into the team chat without opening the results table.

The table deserves a read first. Numbers from an eval of a Claude application, which runs test inputs through the app and grades the outputs, should be sanity-checked before anyone reports or relies on them. That applies wherever the number appears, whether in chat, a metrics file or an HTML report. The test is that every metric on every row is present and plausible. She checks that each essay has a grade, a `cost_usd`, a `latency_s` and a filled `usage`, and that the values look like real measurements. If one fails, she stops and does not present the result.